**Is it fine to show the compaction summary as a "conversation recap" in my UI?**

*The API already hands me a tidy summary in the `compaction` block. The prompt tells Claude to skip protected values, so it should be safe to display, right?*

No, keep it away from end users. With threshold compaction in the Claude Messages API (beta header `compact-2026-01-12`, edit type `compact_20260112`), the `compaction` block holds the summary that stands in for older context.

On Claude Opus 5.6 and Claude Sonnet 5.6, the default summarization prompt does ask Claude to leave out values your system prompt or system messages mark as not to be revealed, and your custom `instructions` can ask for the same. That direction is no guarantee, because a summary can still include confidential values. Append the block to your messages so the conversation continues from it, and leave it out of what users see.